The treasurer of a board-game publisher needs a "before" column for a spending spreadsheet. The rules-question bot uses Claude Opus 4.8, the playtest summarizer uses Claude Opus 5, and she has left room for two sets of rates.

One set is enough. Claude Opus 4.8 and Claude Opus 5 both cost $5 USD per million input tokens and $25 USD per million output tokens, and a prompt cache read on either costs $0.50 USD per million tokens. A month with 10 million input tokens and 2 million output tokens comes to $100 USD on either model.

The cache read price differs by model, so $0.50 USD shouldn't be copied into other rows. Claude Fable 5.2 charges $0.20 USD per million tokens for cache reads, along with $8 USD for input and $40 USD for output.